The owner of an online music academy gets complaints about its Mac app. Students whose connection drops end up on a confusing screen, and some actions seem to fire twice. She asks her developer what to review.

The Meeting SDK macOS runbook in the Zoom plugin, a partner-built Claude plugin in `anthropics/knowledge-work-plugins`, has a step called "Confirm Event/State Handling" with three checks. The app should correlate meeting and session state changes with participant identity and role. It should handle reconnect and waiting-room transitions explicitly. Its callback, promise and event handlers should be idempotent, meaning that running one again does not repeat its effect, which the runbook recommends to avoid duplicate actions.

The developer adds explicit handling for reconnects and the waiting room, then reviews each handler for repeated effects.